**Q: I heard we have to get Enterprise Frontier Safeguards fully running before our customers can apply for ZDR. True?**

Only the approval is required. To let end customers apply to Anthropic for zero data retention (ZDR) on Claude Platform, Anthropic must approve your company for Enterprise Frontier Safeguards, but you don't have to set it up. If your company isn't approved yet, apply for Enterprise Frontier Safeguards. The approval also doesn't hold up the terms: you can accept the Platform Zero Data Retention terms before Anthropic has approved your company.